**Which C library a Linux machine needs to host Claude Desktop over SSH**

Two C libraries are acceptable on a Linux machine that users will reach from Claude Desktop over SSH: musl, or glibc as long as its version is 2.17 or newer. A glibc release older than 2.17 doesn't meet the host requirements for SSH remote sessions, the feature that runs the Claude Code engine on a remote machine. An administrator can check a given Linux host by running `ldd --version` there.